Several of the plugins that Gareth syncs from claude.ai include local MCP servers, the kind that communicate over stdio. As a data analyst who opens many short Claude Code cloud sessions, he remembers waiting on those servers before the first reply. One of them, a schema lookup server that he wrote, is needed for his very first question.

Claude Code 2.1.304 (October 19, 2026) improved cloud sessions so that a new conversation's first turn no longer waits for the local (stdio) MCP servers of plugins synced from claude.ai. There is one exception: the first turn still waits for a server that sets this option:

```
alwaysLoad: true
```

Gareth can set it on the schema lookup server and leave it off the others, so his opening turn waits only for the server that it depends on.